scvi-tools 1.x introduced breaking API changes, according to the environment reference in Anthropic's Bio-Research plugin. Data setup moved from the deprecated `scvi.data.setup_anndata(adata, ...)` to `scvi.model.SCVI.setup_anndata(adata, ...)`, where `adata` is the dataset object. Viewing the setup moved from `scvi.data.view_anndata_setup(adata)` to `scvi.model.SCVI.view_anndata_setup(adata)`. The job of `scvi.data.register_tensor_from_anndata(...)` is now built into `setup_anndata`.

```python
# OLD (0.x) - DEPRECATED
scvi.data.setup_anndata(adata, layer="counts", batch_key="batch")

# NEW (1.x) - CURRENT
scvi.model.SCVI.setup_anndata(adata, layer="counts", batch_key="batch")
```